# Code review: an error handler for `query()` in the Python Agent SDK

The submitted fragment wraps a single-shot `query()` call from `claude-agent-sdk`. `ProcessError` signals that the Claude Code process failed, and `ResultError` (SDK 0.2.140 or later) signals that it exited because the run ended with an error result message.

```python
try:
    async for message in query(prompt=prompt, options=options):
        print(message)
except ProcessError as e:
    print(e.exit_code, e.stderr)
except ResultError as e:
    if e.subtype != "success":
        print("run failed")
```

**Comment 1: the second clause never runs.** `ResultError` inherits from `ProcessError`, so the first clause captures it. Put the subclass first. The `exit_code` and `stderr` logging is fine for general process failures, though either attribute can be `None`.

**Comment 2: `"success"` does not mean the run worked.** A failed final request carries `subtype` `"success"` and puts its cause in `terminal_reason`, such as `"api_error"`. The existing test would ignore it. It would notice `error_*` subtypes, which appear when the run reaches a limit you set, like `max_turns` or `max_budget_usd`.

**Comment 3: declined responses are missed too.** These have `stop_reason` `"refusal"` and usually the `"success"` subtype. Switching the test to `terminal_reason` alone would not fix it, because a refusal can show `"completed"` or `"api_error"` there.

The reliable sequence is `data["stop_reason"]`, then `terminal_reason`, then `subtype`:

```python
try:
    async for message in query(prompt=prompt, options=options):
        print(message)
except ResultError as e:
    if e.data.get("stop_reason") == "refusal":
        print("declined")
    elif e.terminal_reason == "api_error":
        print("API error")
    else:
        print("ended with", e.terminal_reason, e.subtype)
except ProcessError as e:
    print(e.exit_code, e.stderr)
```